**Why a plugin's `postinstall` script doesn't run in Claude Code**

A plugin author who relies on a `preinstall` or `postinstall` script will find that it never executes when Claude Code installs the plugin from npm. Dependencies are also left out of the fetch, which goes through the user's npm client. Node.js dependencies get installed separately, again with scripts disabled, provided a supported lockfile sits next to the package's `package.json`. This is how Claude Code handles any `marketplace.json` entry that uses the `npm` plugin source type.